**Troubleshooting: A usage limit still appears on a Claude Ultra account**

*Symptom.* You subscribed to the Claude Ultra plan expecting no five-hour limit, yet your account is being limited.

*Likely cause.* Freedom from the five-hour limit applies only to verified Ultra accounts, which can work at their own pace within the plan's weekly limit. An Ultra account that has not been verified yet is subject to a temporary limit.

*How to confirm.* Open Settings > Usage and look for a bar labeled Current session. When that bar is absent, the account is verified.

*What to do.* No action is needed on your side. Anthropic verifies Ultra accounts automatically to help prevent fraud and abuse, drawing on factors such as account history and payment history. As soon as verification is complete, Anthropic lifts the temporary limit without any request from you.

*A common misunderstanding.* Confirming a phone number at checkout can look like the verification in question, but it is a separate step. Completing it does not remove the temporary limit.

*If the account is already verified.* With no Current session bar on the Usage page, the limit you reached may be a weekly one, since verified Ultra accounts still have weekly usage limits. A subscriber who has a limit reset can use it to bring those weekly limits back to full.